**Q: First time packaging a plugin for Claude for Government. What's the one file I must have, and can I name the plugin something like "Acme Skills"?**

The package is laid out around a manifest at `.claude-plugin/plugin.json`. It is a JSON object, saved as UTF-8 without a byte-order mark. `name` and `version` are required, and you should add a short `description`.

"Acme Skills" won't work as the `name`, because of the capitals and the space. The `name` becomes the plugin's identity everywhere it appears. It uses lowercase letters, digits, hyphens and underscores, runs up to 64 characters, and starts with a letter or digit. This manifest is valid:

```json
{"name": "acme-skills", "version": "1.0.0", "description": "Agency writing skills"}
```